**Where `"memory_store_deleted"` comes from**

The string `"memory_store_deleted"` shows up in a Claude API response once a memory store has been deleted. Code that inspects the reply to the beta call `DELETE /v1/memory_stores/{memory_store_id}` finds this value in the `type` field. The object carrying that field is a `BetaManagedAgentsDeletedMemoryStore`, which confirms that the `memory_store` was deleted.